**How sensitive is an MCP tunnel connect token? And can I look it up again later if I lose it?**

Treat it as highly sensitive: any tunnel client that connects with the token can receive any request for that tunnel. And no, claude.ai displays it only once, so copy it at creation.

For a Claude Enterprise MCP tunnel, an Owner creates it on the tunnel's page by clicking **Create connect token** under **Connect tokens**, entering a name, and selecting a lifetime under **Expires in**. Write down the expiry date at that moment so that you can track it. The Owner then sends the token to the engineer through the organization's secrets manager.